**Showing a new task's description (Python Agent SDK)**

An interface that displays what a freshly created task is about has two places to look after Claude calls `TaskCreate`. The first is the tool's output, and the fallback is the input of the streamed `tool_use` block for that call. Try the output first, under `task.description`, and turn to the input only if that key is missing.

```python
# result: TaskCreate output dict; call_input: streamed tool_use input
description = result["task"].get("description", call_input["description"])
```

The output key needs version 0.2.177 or newer of the Python Agent SDK. Applications that set `cli_path` should also use Claude Code v2.1.317 or newer.